**Our service accounts were created with an older build of the Anthropic Terraform provider, and the config never mentions `deletion_protection`. So they're unprotected, right?**

No, they're protected. On any resource that has the `deletion_protection` argument, the default is `true`, and it applies to resources that an earlier provider build created and to ones that you import. Leaving the argument out of your configuration keeps protection on until you turn it off.

While it's on, the provider stops with an error instead of destroying or replacing the resource. `anthropic_service_account` has the argument, and so do `anthropic_workspace`, `anthropic_federation_rule` and `anthropic_skill`, among others. A resource's page on the Terraform Registry shows whether that type has it.